**Where could personal information in Claude's training data come from?**

*Which inputs to Claude's training might have people's personal details in them?*

Anthropic, in its explanation for consumer products (Claude Free, Pro and Max, including Claude Code on those plans), names four sources that may contain personal data:

1. Information that is publicly available on the Internet.
2. Datasets that Anthropic obtains from third-party businesses under commercial agreements.
3. Data supplied by Anthropic's users or by crowd workers.
4. Data that you permit Anthropic to use to improve Claude, such as your chats and coding sessions.

The wording is "may contain": Anthropic says it does not actively set out to train on personal data, though such data can end up in the training set incidentally.